**Q: I keep seeing a "morning-note" skill mentioned alongside Anthropic's finance agents. What is it, and where does it live?**

The morning-note skill belongs to the earnings-reviewer agent plugin in Anthropic's GitHub repository anthropics/financial-services. Its file is `plugins/agent-plugins/earnings-reviewer/skills/morning-note/SKILL.md`. The skill drafts concise morning meeting notes summarizing overnight developments, trade ideas and key events for coverage stocks, meaning the companies an analyst covers. It is designed for the 7am morning meeting format, which the skill describes as "tight, opinionated, actionable." As with all agent output from that repository, the notes are drafts for review by a qualified professional and are not investment advice.